**Q: Can I label revisions of my uploaded Agent Skill "v1", "v2" and so on? And where's the edit-in-place call for its files on the Claude API?**

A: The platform generates version IDs for custom Skills, and they look like `skver_01AbCdEfGhIjKlMnOpQrStUv`. To change a custom Skill's files, you create a new version of that Skill, which receives a new generated ID.

In a Messages API request you then choose between two styles. Passing a specific `skver_...` ID pins that version, while `"version": "latest"` always resolves to the most recent one. The `latest` setting suits development, because each new version is picked up automatically. In production, pin an ID: with `latest`, a version uploaded by anyone in the workspace immediately changes what your agents run. The date format, such as `20251013`, belongs to Anthropic's pre-built Skills.